The ticket for a landscaping company's crew-dispatch assistant reads "rerun initialization," and the rerun has just gone through. The developer's cursor is over the close button.

One question remains for a Claude Enterprise MCP tunnel once setup passes: did setup interrupt something?

If it did, go back to that install or procedure and finish it. Suppose the rerun happened while a lost Docker Compose `data/` directory was being rebuilt without a backup. Both containers still have to be created again, unless a certificate authority (CA) switch already did that, and an Owner revokes the old connect token if the token is new.

If setup passed and interrupted nothing, check whether the tunnel should switch to a CA that setup added, which has its own procedure. The landscaping company's rerun stood alone, so that check is the developer's next action.